For developers who want a systematic way to add a new feature to a codebase, Anthropic publishes a plugin that splits the job into 7 phases and brings in dedicated agents for codebase exploration, architecture design and quality review. That plugin is the Feature Development Plugin, and its files sit in the `plugins/feature-dev` folder of the `anthropics/claude-plugins-official` repository on GitHub.